After running a tool for Claude Sonnet 5.5, an application returns the output tagged with the ID of the request that produced it. In the Claude Cookbook's Anthropic Python SDK example, the output dictionary is converted to a string by `json.dumps`, and the ID is copied from `tool_use_block.id` into `tool_use_id`. The resulting object, one per `tool_use` block, is the Claude API's `tool_result` block, and all of them travel in a single user turn:

```python
tool_results.append(
    {
        "type": "tool_result",
        "tool_use_id": tool_use_block.id,
        "content": json.dumps(tool_result),
    }
)
# after the last tool has run
full_conversation.append({"role": "user", "content": tool_results})
```